**Q: Multi-agent sessions won't start after moving from self-hosted Claude Managed Agents 0.17.0 to 0.20.0. The coordinator and its subagents share one skill. Where do I look?**

Compare how each agent writes that skill's version. Releases after 0.17.0 began requiring a coordinator and its subagents to write one skill's version the same way, and sessions don't start when they differ. Even `latest` on one agent and the newest version number on another counts as a mismatch.

Choose a single value, either `latest` everywhere or the same number everywhere, and update the agents to use it. Then point the coordinator to the updated subagents, which is the second half of the fix.